**Review exercises: limits of auditing with the Claude Tag API**

These exercises cover the Claude Tag API, a beta API for Claude Enterprise organizations that reports how Claude is configured in Slack. Two terms recur. *Slack defaults* are the organization-wide values set in claude.ai. A *Bundle* is a named set of access such as connectors and repositories, and its *targets* are its attachments.

**1. Name every way that an API-only audit can fall short.**

There are five. Targets cover nothing beyond channels and workspaces. The Bundle list leaves some Bundles out. The channel lists leave some channels out. Some Enterprise Grid workspaces go unlisted. Finally, a shared channel may not match what the API returns.

**2. A channel shared across Enterprise Grid workspaces is read with `include_inherited` set to `true`. In `sources`, the `model` entry has type `slack_channel`. Is that model certain to be in effect?**

It isn't. The type says that the channel sets the value, but in a channel shared across Grid workspaces Claude might use only the Slack defaults, whatever the response contains.

**3. A policy forbids attaching the deployment Bundle to the Slack defaults. Can a loop over the Bundle's targets enforce it?**

It can't detect a violation. An attachment to the Slack defaults never shows up as a target, so the check has to happen in claude.ai.

**4. A new channel, `#design-review`, appears in no channel list. Is Claude's configuration there unknown?**

It can be worked out. Only channels that are set up get listed, so `#design-review` has nothing stored and follows its workspace. Reading that workspace with inherited values gives the answer.